Traffic to a ski resort's guest-messaging assistant swings wildly between weekdays and weekends. The developer wants day-by-day token counts for each Claude model before deciding what to optimize.

Her organization has a credential for the Usage and Cost Analytics API, so she sends the standard token-profile query:

```
GET /v1/organizations/analytics/usage
  ?group_by[]=model
  &time_bucket_width=1d
  &starting_at=<UTC midnight>
  &ending_at=<UTC midnight>
  &limit=1000
```

`group_by[]=model` separates the models, and `time_bucket_width=1d` divides the range into daily buckets. Both `starting_at` and `ending_at` sit on UTC midnights, not midnight in the resort's local time. She sets `limit=1000` and still follows the API's row paging rules when reading results. Each row she gets back splits tokens into uncached input, cache reads, cache creation and output. The read consumes no tokens.